# Two paths without a drawing: A and C1 compared

The geometry estimate in the claude-for-manufacturing plugin normally ties a part's features to a drawing. Its required header field `drawing_revision_priced_to` names the revision every feature was read from. The field is null only where no drawing exists, which happens on two geometry paths, A and C1.

| | Path A | Path C1 |
|---|---|---|
| Input | Text specifications | A STEP or other 3D file |
| Treatment | Built with the same calls as C2, the drawing path | Imported and read, with nothing generated |
| Traceability | Every dimension and tolerance is marked `from_text` | Each feature's `source_ref` names the STEP file |
| `origin` | `built_from_text` or `hand_entered` | `customer_step` or `hand_entered` |
| `drawing_revision_priced_to` | null | null |

Each path has its own warning. A path A estimate supports a ROM, a rough-order-of-magnitude figure, and never a firm quote. For C1, the contract marks STEP import through the connector as unverified, and it says the same of reading the STEP file as text without CAD. C1 also depends on the absence of a drawing: once a C1 line has a drawing, it is C2.

Neither path puts cost figures in the estimate, and no other path does. The geometry estimate carries no hours, no rates and no prices. The `quote-build` skill derives hours from it only after Gate 3, because, in the contract's words, hours derived from a model nobody has confirmed are "a guess with a decimal point". An hours column in the estimate would let an unconfirmed model price a job.